A web operations lead, Sofia, hosts her newsroom's plugin list on one server and put a large plugin archive on a separate download server where there was more space. Editors see the other plugins but not that one.

Claude Desktop on 3P reads the list as a plugin marketplace, a catalog file named `marketplace.json`. A plugin goes missing from the **Plugins** page when its archive sits on a different origin from `marketplace.json`. Splitting the two across servers, as Sofia did, produces exactly this symptom even though the marketplace itself loads.

To bring the plugin back, she has to serve the archive from the same origin as `marketplace.json`. Sofia moves the archive onto the origin that already serves the catalog and has the plugin's listing point to the new location.